**Choosing Among the Tag Skills in Seasonal Planner for Etsy**

The Seasonal Planner for Etsy plugin in the Claude marketplace comes with five skills: seasonal-calendar, season-keywords, season-tag-plan, schedule-season-change and after-season-cleanup. The last three all concern changes to the tags on Etsy listings, and the right one depends on what the seller is asking for.

**Is the question which listings suit a holiday?** Then season-tag-plan applies. It is used when a seller wants to know which listings fit Christmas, Valentine's Day, Mother's Day, Father's Day, Easter or a similar occasion. The skill both plans and applies seasonal tags, works on one holiday at a time, and sets out the tags before and after.

**Should the tags go live later, on a particular date?** Then schedule-season-change applies. It schedules seasonal tag changes so that they reach the Etsy listings on a day the seller chooses.

**Does the seller want to review or call off a pending change?** This is also a job for schedule-season-change, since the skill can show what is scheduled and can cancel it.

**Has the holiday already passed?** Then after-season-cleanup applies. It locates listings on which holiday tags remain and swaps the tags back. A typical trigger is a seller asking to remove Christmas, Valentine or other seasonal tags.

| Seller's situation | Skill |
|---|---|
| Wants seasonal tags planned and applied for one holiday | season-tag-plan |
| Wants tags to change on a chosen day | schedule-season-change |
| Wants to see or cancel scheduled changes | schedule-season-change |
| Still has holiday tags after the holiday | after-season-cleanup |